A subscriber who sees `Request rejected (429)` in Claude Code may not be sending requests on the subscription at all. An `ANTHROPIC_API_KEY` variable left in the environment can route them through a low-tier API key instead. To find out which credential is active and confirm that it matches what you intended, run the `/status` command.